**Q: Anthropic holds the secret for my Claude directory connector, but a customer's admin also entered an OAuth client for our URL. Which one wins? Does Claude try each until one works?**

For new connections, Claude checks three places in order and uses the first client it finds:

1. A client that an admin in the user's organization entered for your server's URL, such as when adding it as a custom connector
2. The client you entered in the developer portal
3. A client Anthropic set up for your server's URL

The admin's client therefore comes first. Claude doesn't retry down the list: if the organization's or Anthropic's client has a different client ID from your listing's, sign-in fails instead of moving to the next one. Some connections, such as older ones, skip your portal client.